**I assumed any production CAD model could be swept automatically. Is that not true?**

It is not true. Automated variant generation depends on the model being parametric, meaning it is built from driving dimensions: change a parameter such as `wall_thickness` and the geometry regenerates. The design-space-explore skill in Claude for Manufacturing warns that many real production models are not properly parametric, and that automated variant generation will not work on one that isn't. The skill calls this "the single biggest practical risk in the skill," and for that reason it puts a check of the Autodesk Fusion model's driving parameters ahead of any variant generation.